`HttpResponse` is the return type of `client.Files.Download` in the Anthropic C# SDK. The method takes a Claude Files API file ID, and the response offers two ways to read its body: `ReadAsStream()` for a `Stream`, or `ReadAsString()` for a string. Using `client.Files` without a beta header requires SDK 12.41.0 or later.

```csharp
using System.IO;
using Anthropic;

AnthropicClient client = new();

using var download = await client.Files.Download("file_011CNha8iCJcU1wXNR6q4V8w");
await using Stream body = await download.ReadAsStream();
```